**Why does my `local_command_output` handler never fire?**

*I send `/usage` as a prompt through the TypeScript Agent SDK and listen for `SDKLocalCommandOutputMessage`. The name suggests that's where command output lands, yet I get nothing.*

The handler is waiting on a message that never comes. `SDKLocalCommandOutputMessage` (`type: "system"`, `subtype: "local_command_output"`) exists as a type in the TypeScript Agent SDK, but Claude Code doesn't emit it. When you send a command such as `/context` or `/usage` as a prompt, the output reaches you as an `SDKAssistantMessage`. Read command output in the code that handles assistant messages, and drop the `local_command_output` branch.